A sales rep hears that her company is adopting AI outreach software and asks her manager whether the vendor means to help sellers or make them unnecessary. She also wants to know what the vendor plans to build next.

For Apollo, the sales engagement platform that uses Claude, Anthropic's customer story records the answer of Tyler Phillips, its AI Product Lead. "I believe in human plus AI versus replacing humans," he said. "We're creating a cohesive end-to-end experience where Claude acts as your teammate." Apollo described its next step as building an agentic system, one that takes actions instead of only writing text. That system would execute actions through Apollo's APIs, answer product questions and guide users through complex workflows. Apollo presented it as its next frontier, not as a finished feature.